**The `api_key` argument of `voyageai.Client`**

`api_key` passes a Voyage AI key directly to the client constructor in the `voyageai` Python package:

```python
import voyageai

vo = voyageai.Client(api_key="<your model API key>")
```

The argument is optional. Called with no arguments, `voyageai.Client()` automatically reads the key from the `VOYAGE_API_KEY` environment variable, which is set in the shell beforehand:

```bash
export VOYAGE_API_KEY="<your model API key>"
```

In both forms, the placeholder stands for a model API key created in MongoDB Atlas.